**Does making my tools async change the security picture at all?**

*I'm moving a slow tool over to async tools on the Claude API. I figured it only affects latency. Anything else I should think about?*

It affects your exposure to prompt injection too. An async tool's result can show up much later in the conversation than the call that asked for it. That delay raises the chance that someone can plant fake text that looks like the tool's result.

Prompt injection here means attacker-influenced text, such as an email or a fetched page, that tries to steer Claude. Picture an agent waiting on a refund approval while another tool returns a customer email phrased as that approval. If the email is taken as real and no other check exists, the refund gets paid. Put the approval check in your own code.